**Two brewery bots, one find-and-replace**

A craft brewery runs two agents that operate desktop software by mouse and keyboard. The older one logs tank readings and was written with `computer_20250124`; the newer one prints keg labels and uses `computer_20251124`. The developer wants both on a newer Claude model and hopes that one text substitution will do it.

The substitution target is the same for both. On a Claude model that supports the computer use toolset, `computer_toolset_20260801` replaces either of these computer use tool versions. She should first confirm that her chosen model supports the toolset, because a version the model doesn't accept returns a 400 error from the Claude API.

Editing the type string does not finish the job. The migration from `computer_20251124` involves other changes, described under "Migrate from `computer_20251124`", and she needs to make those after swapping the type.